**Which server name does an `mcp_tool` hook need for a plugin's MCP server?**

*My plugin `my-plugin` bundles an MCP server under the key `db`. I figured the hook just takes `"server": "db"`. Correct?*

No, the bare key isn't the right value there. An MCP tool hook (`"type": "mcp_tool"`) in Claude Code calls a tool on a configured MCP server, and when that server is bundled with a plugin, the `server` field takes the scoped name in the form `plugin:<plugin-name>:<server-name>`. With a plugin called `my-plugin` and a server key of `db`, that is `plugin:my-plugin:db`. The required `tool` field still holds the name of the tool to call on that server; `security_scan` below stands in for yours.

```json
{
  "type": "mcp_tool",
  "server": "plugin:my-plugin:db",
  "tool": "security_scan"
}
```